`Feedback()` is the `IMeetingAICompanionQueryItem` method that sends a user's quality judgment on an AI Query answer in the Zoom Meeting SDK for Windows. It takes `MeetingAICompanionQueryFeedbackType_Good` or `MeetingAICompanionQueryFeedbackType_Bad`. The Zoom plugin's AI Companion example in anthropics/knowledge-work-plugins shows both calls commented out in the success branch of `onReceiveQueryAnswer`, to be sent if the user indicates quality.

```cpp
// Send feedback if user indicates quality
// pQueryItem->Feedback(MeetingAICompanionQueryFeedbackType_Good);
// or
// pQueryItem->Feedback(MeetingAICompanionQueryFeedbackType_Bad);
```